A scoped beta with internal early adopters is what the strongest enterprise programs run, according to Anthropic, which also holds that the strongest rollouts begin with the organization's own innovators. Both claims concern deploying Claude across a company, and the reasons behind them are among the topics of "Enterprise Readiness: A CISO's Guide to Deploying Claude," a webinar Anthropic makes available on demand.